Looking for the methods that create agents, environments and sessions for Claude Managed Agents in PHP? The path to each passes through one extra step after the client object. An agent comes from `$client->beta->agents->create`, an environment from `$client->beta->environments->create`, and a session from `$client->beta->sessions->create`. The element all three paths share is `beta`, the client property that groups the Managed Agents resources in the Anthropic PHP SDK. Of the three, the session call comes after the agent call, because a session needs an agent that already exists.